**A second `helm install` of `cma-sandboxes`**

A second `helm install` of the `cma-sandboxes` chart adds another Claude Managed Agents environment to a Kubernetes cluster that already runs self-hosted sandboxes. One Helm release holds the sandboxes of one environment, so the new release goes into a namespace of its own. That namespace is labelled the same way as the first and has its own Secret and its own certificate, whose name is that namespace's Service address. The settings file is the one the first release uses. On EKS the later release also needs `--set runtimeClass.create=false`, as shown here:

```sh
helm install cma-second oci://us-docker.pkg.dev/anthropic-public-registry/sandboxes/charts/cma-sandboxes --version <version> --namespace cma-second -f cma-values.yaml --set runtimeClass.create=false --wait
```